Claude's Skills, called "Skills by Claude" in Anthropic's customer story on IFS Nexus Black, help IFS manage the complex context that comes with decades of industrial data. IFS is a global software company with four decades of industrial experience. The stated result is that engineers receive relevant, accurate information without drowning in documentation.